Kenji's support team wants a small bot in their Zoom chat, and he has to choose among Zoom's four OAuth 2.0 flows. For a Team Chat bot, the Zoom plugin's OAuth flows guide in anthropics/knowledge-work-plugins points to Client Authorization, also called the Chatbot flow. It uses the grant type `client_credentials` and fits an app that needs the `imchat:bot` scope.

The guide describes this flow as simpler than Server-to-Server OAuth, the flow for backend automation on one's own Zoom account. Both are two-legged, meaning the app acts on its own with no user involved, but the Chatbot flow needs no Account ID. Its limit is firm: it is meant only for building a Team Chat bot. If Kenji later wants general backend automation on his account, the guide's match is Server-to-Server OAuth with `account_credentials`.